MIGRATION.md, on the main branch of the anthropics/anthropic-sdk-python repository on GitHub, is the v1 migration guide for the Anthropic Python SDK. It holds the list of breaking changes that apply to a project upgrading from a 0.x release of the SDK to v1. The guide's address is https://github.com/anthropics/anthropic-sdk-python/blob/main/MIGRATION.md.